An operations analyst uses an MCP tool in Claude Code that pauses to ask for form input, and she gives the same answers each time. During overnight runs she would prefer to have such requests turned down automatically.

`Elicitation` and `ElicitationResult` are hook events, points where Claude Code runs a user-defined handler, that fire inside MCP tool execution. Both decide through `hookSpecificOutput` with two fields: `action`, which is accept, decline or cancel, and `content`, which holds the form field values. Her daytime hook can accept and supply `content`. Her overnight hook can decline:

```json
{
  "hookSpecificOutput": {
    "hookEventName": "Elicitation",
    "action": "decline"
  }
}
```

A top-level `decision: "block"` declines as well, which gives her a second way to get the same outcome.